Don't write a webhook handler that expects a workspace ID or a failure reason in key and bucket events from Claude API organization webhooks (beta). One customer-managed encryption key can serve several workspaces, so a key event names none. A customer-owned storage event is silent on why the bucket failed and on which workspaces rely on it. What both kinds supply inside `data` is the event's `type`, the resource's `id` and the `organization_id`:

```json
"data": {
  "type": "external_storage.failed",
  "id": "estrg_01SDCCSbTxrXDpWc1phhtcfK",
  "organization_id": "org_011CZkZBj9RsYd3wNcHvKq6t"
}
```